**If the AI is capable of answering a customer message, that settles it, right? Hand it over?**

Capability doesn't settle it. In the 4D Framework, as Claude Academy's AI Fluency for Small Businesses course teaches it, the decision about what to hand over is called Task Delegation, and the question to ask is "should AI do this?", not just "can it?". Documented FAQs are great candidates for AI. Complaints and judgment calls stay with people. So a message asking about your written return policy is a good one to delegate, while a message from a customer complaining about your service belongs with a human, even if an AI could produce a reply to it.